**Vault files in `ant apply`**

A vault file declares a Claude API vault for `ant apply` and needs `ant` CLI version 1.34.0 or later. Other resource kinds can be inferred from a file name that starts with the kind, but vaults can't: a name such as `vault_staging.yaml` tells `ant apply` nothing. The reason is that other tools name their secrets files `vault.yml`. For the file to be recognized, keep it in `vaults/` or give it `type: vault`.